**Command output arrives all at once when streaming code execution**

A streaming client of the Claude API (`"stream": true`) does not receive sandbox output piece by piece from the code execution tool. After the tool input has streamed, there is a pause while the command executes. The full result follows, so no deltas need assembling: for Bash, `stdout`, `stderr`, `return_code` and `content` come together in a `bash_code_execution_tool_result` block. The one event that carries each whole result block is `content_block_start`.